**Control and accountability for agents in production**

Autonomous agents can now take actions across systems, make decisions without manual human review, and operate at scale. The webinar "Claude on Google Cloud: Monitoring and Securing Agents at Scale" starts from that observation and draws two questions from it for security and IT teams. One concerns control: how does a team enforce what an agent is allowed to do? The other concerns accountability: how does a team trace and audit what the agent actually did?

The webinar is a technical session from Anthropic and Google Cloud, available on demand, and it addresses both questions for Claude agents running in production. Its material falls into three parts: building the agents with the Claude Agent SDK, applying guardrails at every tool call, and sending traces and audit events into Google Cloud Observability. A tool call is the point at which an agent uses one of its tools.

Anthropic's Claude Agent SDK figures in the answer to each question. On the control side, the webinar explains how the SDK's hooks and permission layers let developers enforce policy on every tool call. On the accountability side, it explains how the SDK emits OpenTelemetry traces and audit events, which go into Google Cloud Observability. The SDK used to build the agent is therefore also a place where policy is enforced and the origin of the traces and audit events about the agent's activity.